Claude Opus 5.6 comes with a data retention requirement, and that requirement shaped the advice Anthropic gave when it deprecated Claude Opus 4.5 (`claude-opus-4-5-20251101`) on November 23, 2026. Developers were told to move to `claude-opus-5-6` as the normal path. The notice made one exception: an organization unable to meet the requirement was pointed to Claude Opus 5.5, whose API model ID is `claude-opus-5-5`. Deprecated means that a model still works but is no longer recommended and has a retirement date, which for Claude Opus 4.5 on the Claude API was set to January 22, 2027.